**Design note: inspectable workflows in ToolUniverse**

*Context.* ToolUniverse is an ecosystem for AI scientists, meaning AI agents that carry out scientific work with researchers. Claude uses it through the ToolUniverse desktop extension in the Claude Desktop App. This note describes four properties of its design.

*Standardized tool use.* Tools reach an AI scientist either as local Python functions or as remote services served through MCP, an open standard. ToolUniverse standardizes how these tools are discovered and executed.

*Inspectability.* That design makes every step open to inspection. An AI scientist composes an end-to-end workflow that links datasets, models and analysis pipelines. Inputs and outputs are recorded before the next action is chosen, so the record of a step exists ahead of the decision that follows it.

*A continuous loop.* When people and AI collaborate, ToolUniverse supports a cycle with four parts:

1. Generating hypotheses.
2. Making information-seeking tool calls.
3. Executing research objectives.
4. Refining internal models as new experimental data arrive and insights are generated.

*Boundary of responsibility.* The databases and services behind the tools belong to third parties. ToolUniverse states that it acts solely as an integration platform. Copyrights and intellectual property rights in the data, content and services stay with their original sources and owners, and ToolUniverse bears no responsibility for whether those external resources are accurate, complete or still available. An inspectable workflow shows what went into a step and what came out, while the quality of the underlying data falls outside what ToolUniverse takes responsibility for.